"What to cut" is the third question in the Presentation Pass Prompt, which Anthropic's math-olympiad skill uses to clean up a verified proof. It asks which steps verify without illuminating. The prompt says discovery leaves "a debris field": sanity checks, dead ends that were backed out of, and remarks such as "note that X (we won't use this)". All of these are to be deleted. Its test is: "If a paragraph can be removed and the proof still compiles in the reader's head, remove it."